**`pause_turn` in code execution requests**

`pause_turn` is a `stop_reason` value that the Messages API can return when it pauses a long-running turn. With code execution, the tool that lets Claude run Python in a container on Anthropic's side, the developer's code sends one request and usually gets back the finished answer. `pause_turn` marks the exception: the turn is paused, and Claude continues once the response's content is sent back as an assistant message with the same tools.